**Fetching or removing one skill version in Go: which string to pass**

The path /v1/skills/{skill_id}/versions/{version} names both a skill and a version, but the two Anthropic Go SDK (anthropic-sdk-go) methods that use it have only one positional string, and that string is `version`. Putting a skill ID in that position is the mistake to avoid. Reading the version is a GET that yields `*anthropic.SkillVersion`, done by `client.Skills.Versions.Get`. Removing it is a DELETE that yields `*anthropic.DeletedSkillVersion`, done by `client.Skills.Versions.Delete`.

```go
// Signatures
client.Skills.Versions.Get(ctx context.Context, version string, params anthropic.SkillVersionGetParams) (*anthropic.SkillVersion, error)
client.Skills.Versions.Delete(ctx context.Context, version string, params anthropic.SkillVersionDeleteParams) (*anthropic.DeletedSkillVersion, error)
```